**Q: We handle Medicare, Commercial and Medicaid lines. Beyond getting the placeholders right, what should go into our letter templates for the Prior Authorization Review skill?**

The template guide for the Prior Authorization Review skill in anthropics/healthcare gives three pieces of advice here. First, make sure that required regulatory disclosures are present in the notification letters, such as appeal rights for denials. Second, create separate templates for each payer type: Medicare, Commercial and Medicaid. The guide's example file names follow that pattern, with `medicare_approval_letter.txt`, `commercial_denial_template.txt` and `medicaid_pend_notification.txt`. Third, replace the placeholder letterhead with your organization's own letterhead.